**Questions and answers: cache markers and TTLs in the Claude Go SDK**

*Where does prompt caching get switched on in a Go request to the Claude API?*

On a content block, through its `CacheControl` field. The `System` field of `anthropic.MessageNewParams` has the type `[]anthropic.TextBlockParam`, so a system prompt is a slice of text blocks, and each block can carry that field.

*If the system prompt has several blocks, which one gets the marker?*

The last one. A `CacheControl` value on the final `System` block caches the request's tools and the system prompt together.

*What is the shortest correct form?*

```go
System: []anthropic.TextBlockParam{{
    Text:         longSystemPrompt,
    CacheControl: anthropic.NewCacheControlEphemeralParam(),
}},
```

`NewCacheControlEphemeralParam()` takes no arguments and yields the default TTL (time to live, the lifetime of the cache entry), which is 5 minutes.

*Can the entry last longer than 5 minutes?*

Yes, a 1-hour TTL is available. Replace the constructor call with a struct literal that sets `TTL`:

```go
CacheControl: anthropic.CacheControlEphemeralParam{TTL: anthropic.CacheControlEphemeralTTLTTL1h},
```

The letters `TTL` appear twice in a row in the constant's name, `CacheControlEphemeralTTLTTL1h`, and that spelling is correct.

*Does a developer always have to pick the block?*

No. `MessageNewParams` has its own top-level `CacheControl` field. When it is set, the marker is placed automatically on the last cacheable block of the request. It is an alternative to marking a specific block by hand.